Completing complex tasks in a single pass was what made Opus 4.5 the turning point for Chase Adams, Rocket Money's VP of AI Engineering, when choosing a model for a financial agent. He and Aaron Dignan, VP of Product & AI, had experience to judge with: they had spent years together on an AI automation platform, integrating every major model. Their internal comparisons repeatedly showed Claude's approach to agentic engineering giving the best output quality and reliability, and Claude became the foundation of Rowan, Rocket Money's agent.